What should happen after a recruiter presses the button to link Zoom to a hiring tool? Tomás, who maintains the tool, needs the order of events before he writes any handlers.

The Zoom plugin's authentication-flows guide, in Anthropic's knowledge-work-plugins repository, lays out the User OAuth (Authorization Code) flow, which lets an app act for an individual Zoom user:

```
1. User clicks "Connect to Zoom"
2. Redirect to: https://zoom.us/oauth/authorize?response_type=code&client_id=XXX&redirect_uri=YYY&state=ZZZ
3. User grants permission
4. Zoom redirects to callback: https://yourapp.com/callback?code=AUTH_CODE&state=ZZZ
5. Exchange code for tokens
6. Use access_token for API calls
7. Refresh when expired
```

Tomás therefore sends the recruiter to Zoom's authorize URL and waits for Zoom to return to his callback with `code` and `state`. The code still has to be traded for tokens. His API calls then use the `access_token`, which he refreshes once it expires.